Hannah is writing a small HTTP wrapper for her university lab's admin tooling. One function fetches the record of a trusted identity provider from the Claude API, and she needs to decide which header arguments to expose and whether callers must supply them.

For the beta Get Federation Issuer endpoint, `GET /v1/organizations/federation_issuers/{federation_issuer_id}`, two Anthropic headers are accepted and both are optional. `anthropic-version` is a string, for example `2026-10-21`. `anthropic-beta` is an array of AnthropicBeta values. Hannah can therefore model the first as an optional string argument and the second as an optional list.

Authentication is a separate matter and is required. Retrieving a federation issuer, which is an external OIDC identity provider registered with the organization, needs an OAuth access token with the `org:admin` scope, sent as `Authorization: Bearer`. Admin API keys are not accepted.